**How Claude queries a system without holding its credential**

Claude can query a data warehouse from a Slack channel even though its sandbox, the isolated environment for the thread, holds none of the provisioned connector credentials. The credential is added only as the request crosses the network boundary, where Agent Proxy fetches it at that moment and attaches it. Admins should also expect that a saved credential will not be shown again. Between uses, Claude Tag keeps these connector credentials in its credential store.